`account:master` overlaps with both of the other Account scopes among Zoom's classic OAuth scopes, as listed in the Zoom plugin of Anthropic's knowledge-work-plugins repository. It shares "Update the account owner", "Upload virtual background files" and "Delete virtual background files" with `account:write:admin`. It shares "Get account's managed domains" and "Get account's trusted domains" with `account:read:admin`, and those two domain APIs are absent from the `account:write:admin` list.